The plus button in Claude Desktop connected to Claude for Government adds a file for Claude to read. PDFs and text files are examples of what can be attached. After adding one, you can ask Claude for a summary of it. In Claude Desktop versions before version 4, where Chat and Cowork are separate choices, Chat is the one to choose for attached files.